**Keeping the cached prefix intact as time passes**

Prompt caching on the Claude API depends on the start of the prompt matching what was sent before, so edits to earlier content break the match. A value that changes every turn therefore belongs at the end of the conversation. Elapsed time shown to the model is such a value. Put each new reading, along with any limit it is measured against, after the latest user message, and leave everything earlier untouched.